`slack_channel_set_up_settings_refused` is a channel setup error code in the Claude Tag API (beta, Claude Enterprise organizations only). It has status `400`, and its message follows this pattern, where braces mark the parts that vary:

```text
settings.{setting}: {reason}
```

The API refused one of the settings in the setup request. The Slack channel remains set up, with nothing stored. Correct the setting first. After that, either change the channel's settings or send the setup request again.